Developers on the Claude API, Claude in Amazon Bedrock, Claude Platform on AWS, Claude Models on Google Cloud (Google managed), and Claude in Microsoft Foundry can all reach the Sonnet model that Anthropic released on September 28, 2026. That model is Claude Sonnet 5.5, and the ID it launched with is `claude-sonnet-5-5`.